**Working in Claude Code without routine prompts, with a background check**

Irreversible actions, destructive actions and actions directed outside the user's environment are what a background classifier in Claude Code is designed to stop. It reviews most of what Claude does while the routine permission prompts are dropped. After a block, the usual result is that Claude either switches to a safer route or requests the user's approval to continue. The permission mode that works this way is Auto mode.